**Does the Claude Platform docs MCP server only do search?**

*I assumed it was a single search tool and that I'd have to fetch pages some other way.*

It has more than one tool. The Claude Platform docs MCP server, which is the recommended way for an agent to read live Claude Platform documentation, offers four:

- `search_docs`
- `get_doc`
- `get_navigation`
- `get_api_endpoint`

If `search_docs` and `get_doc` are available in your session, use them. Check the owner before relying on any of these names, because a tool belongs to this server only when the server's name contains `claude-platform`. A web fetch tool or `curl` is the fallback for when the server's tools are unavailable or a call to one of them fails.